Parallel agents building one table must never compete for the same file, and a retry after a partial write should cost nothing. Anthropic's Claude Code Migration Kit meets both needs in its gap inventory step. Retries are free because the orchestrator's final merge dedupes on (file, symbol, source_construct) keys before a deterministic sort. Contention is avoided by giving every classifier agent a separate shard to write, named `migration/inventory.<category>.tsv`.